**The header values `2026-10-21` and `managed-agents-2026-04-01`**

The values `2026-10-21` and `managed-agents-2026-04-01` appear in each of Anthropic's curl examples for polling a self-hosted environment's work queue, whether the call goes to `api.anthropic.com`, Claude Platform on AWS or Google Cloud (Anthropic managed). The first goes in the `anthropic-version` header and the second in the `anthropic-beta` header. Both headers are optional on this Claude API route, `GET /v1/environments/{environment_id}/work/poll`, which is in beta and is called Poll for Work. Developers need not call it themselves, as the pre-built environment worker from the SDKs and CLI does so.